A game studio's provisioning bot has been adding artists to the company's Claude organization with the `user` role. Now it must also bring in contractors with the `managed` role and place some people in teams on arrival. The developer needs to know whether the bot's current key is enough.

On Claude Enterprise, an Enterprise Admin API key carries scopes, the permissions that decide which requests it can make. Creating an invite with the Admin API's `POST /v1/organizations/invites` always requires `write:members`. Two cases additionally require `write:rbac_groups`:

- `role` is `managed`.
- `rbac_group_ids`, the list of groups to assign on acceptance, is non-empty.

Either condition is enough by itself. A `managed` invite with no groups needs both scopes, and so does a `user` invite that lists a group. The studio's bot therefore needs a key with `write:members` and `write:rbac_groups`.